`ListToolsRequest` is the type that the Model Context Protocol (MCP) 2026-07-28 schema gives to a client's request for a server's tools. It inherits from `PaginatedRequest` and has four fields, none of them optional: `jsonrpc`, fixed at `"2.0"`; `id`, a `RequestId`; `params`, typed `PaginatedRequestParams`; and `method`, fixed at `"tools/list"`.

```typescript
interface ListToolsRequest {
  jsonrpc: "2.0";
  id: RequestId;
  params: PaginatedRequestParams;
  method: "tools/list";
}
```